# Review notes: a design system plugin for Claude Desktop on 3P

A colleague submitted this setup to share the Acme design system, the brand templates Claude follows in Design and Slides, with Claude Desktop on third-party (3P) users.

```json
{
  "allowedPluginMarketplaces": [
    {
      "source": "github",
      "repo": "acme/brands",
      "ref": "main",
      "credentialKind": "userGit"
    }
  ],
  "artifactsDesignSystemPlugins": ["acme-design-system@acme-brands"]
}
```

```text
acme-design-system/        kept in a separate repository
  .claude-plugin/
    plugin.json
  brand/
    README.md
    tokens.json
```

**Comment 1: `ref` is a branch.** A Git marketplace needs the full 40-character commit, for example `3f9c1a7be04d52816f0c9d3e8a7b64125de0f983`. This is the fix whenever the app's `main.log` shows `unpinned` beside the plugin's name. For a marketplace on a web server, the fix for the same word is to set `manifestSha256`.

**Comment 2: the plugin is outside `acme/brands`.** A plugin's folder must be in the same repository as marketplace.json, and not a Git submodule. When `main.log` reports `external`, the remedy is to move the plugin into the marketplace's own repository, so please do that now.

**Comment 3: the folder is called `brand`.** Rename it to exactly `design-system`. The folder name is the thing to check when a design system shows up in the app but Claude can't read it.

**Comment 4: if we serve the plugin as an archive later.** Should `main.log` show `unverified`, add the archive's `sha256` to marketplace.json. Using a web server other than the inference gateway or bootstrap server needs Claude Desktop 6.6395.0 or later, plus both `manifestSha256` in the marketplace's entry and that `sha256`.